**When a session lands on an earlier model or on Sonnet**

A Claude Code user on Google Cloud's Agent Platform or Amazon Bedrock may get a notice and end up on an earlier version of the default model. That means the default itself was unavailable. Ending up on the default Sonnet model means the default was an Opus model and not one Opus version was available. In both cases the notice and the fallback follow Claude Code's startup check.